**Side by side: `axt-verify` and a self-maintained verifier when signing keys change**

There are two ways to check the signed checkpoints of an Access Transparency transparency log (beta): run Anthropic's `axt-verify` tool, or maintain verification code of your own. A checkpoint is the signed note that commits to every entry in the log. The two approaches carry different duties during key changes.

| Situation | `axt-verify` | Your own verifier |
| --- | --- | --- |
| A second, ML-DSA-65 signature joins the ECDSA one on checkpoints served from February 5, 2027 | No action | Finish two changes before that date |
| A new key replaces the ECDSA key | Upgrade on the switch date | Add the new fingerprint and its switch date before that date |

**The added signature.** Checkpoints served earlier than February 5, 2027, have the ECDSA signature alone. `axt-verify` is unaffected by the second one because it checks the signatures made by whichever keys are compiled into the release you run. Custom code has to tolerate several signature lines on one checkpoint. It also has to look at each key's `algorithm` first and pass over unsupported keys without parsing their `verifier_key`.

**The replacement.** Built-in keys are also why a replacement does require action from `axt-verify` users. The tool never obtains a key from the API, so a release that lacks the key in use ends with exit status `1`. Running the matching release makes the failure go away. That release is published on the switch date, so the upgrade belongs on that day.

A custom verifier works in the opposite order. Its preparation happens ahead of time, with the new fingerprint and the date entered before the switch arrives.